A freelance bookkeeper hears from a friend that the separately named workspace in their AI assistant has been folded into the main product. She wonders whether the change applies to her subscription.

Anthropic announced that Claude Cowork is now just Claude. The stated reason was that users don't have to choose where to get work done, and Anthropic described the result as a simpler experience.

Timing depends on the plan. At the time of the announcement, the update was rolling out to Pro, Max, and Ultra plans, with more plans to follow. If the bookkeeper was on one of those three, she was in the group receiving it. For people on a different plan, Anthropic said that they would be walked through the update in the product.